The `financial-statements` skill in Anthropic's finance plugin (knowledge-work-plugins repository) lists a bad debt provision and inventory adjustments as the fourth and fifth of its eight period-end adjustments. The bad debt provision adjusts the allowance for credit losses, based on aging analysis and historical loss rates. Inventory adjustments record write-downs for inventory that is obsolete, slow-moving or impaired.